**I work in utilization management at a Medicaid MCO. Is Anthropic's prior auth skill something that makes the final call on requests for us?**

It doesn't make the final call. The Prior Authorization Review Skill, in Anthropic's GitHub repository anthropics/healthcare, is a Claude Code skill built for health insurance payer organizations, meaning Medicare Advantage plans, commercial plans and Medicaid managed care organizations (MCOs) like yours. It takes in prior authorization (PA) requests from healthcare providers, validates medical necessity against coverage policies and produces a proposed decision with documentation. What it produces is a draft recommendation only. Appropriate professionals must review and confirm each one before it becomes a final decision, and your organization, as the payer, remains fully responsible for every final authorization decision.